**Which credential can list the connectors in our Claude Enterprise org, and can I see who approved or blocked them through the API?**

A Compliance Access Key with the `read:compliance_org_data` scope can read your organization's connectors and connector requests. It does so through the Connectors API, which is part of the Admin API and is in beta for Claude Enterprise organizations. This read access was added on December 9, 2026.

For the history of decisions, use the Activity Feed in the Compliance API. It records the approvals, denials, and blocks that Enterprise Admin API keys make, so you can pair the connector data with those recorded actions.